Ship-tracking data streams through a Rust service at a port authority, and Claude turns berth changes into plain-language notices. The maintainer has been sketching a custom wrapper around every call so the calls show up in the port's monitoring. He would rather switch on something built in.

The Anthropic Rust SDK supports OpenTelemetry tracing, which emits a span for each request that the SDK sends. For tracing in Rust, the crate is added with a Cargo feature named `opentelemetry-0_33`:

```bash
cargo add anthropic --features opentelemetry-0_33
```

The feature name uses an underscore in `0_33`. After the install, the service registers a tracer provider, the OpenTelemetry object that creates spans, before the first call to be traced, and its exporter sends the spans onward. If the service doesn't use the OpenTelemetry SDK yet, it also adds the OpenTelemetry crates at 0.33, because their version has to match the feature's name.